**Turning off Claude Ship**

Claude Ship, the set of agents for GitHub pull requests, is shut down one agent at a time in a fixed order:

1. Claude Approvals, which applies the team's approval policy
2. PR Steward, which pushes fixes
3. Code Review, which finds problems in changes

Claude Approvals has to go before Code Review. An approval policy can start billed reviews even where Code Review is off, so disabling Code Review first would not stop those charges.